**Q: How does my web app find out that someone else turned their camera on or off in a Zoom Video SDK session, and what should it do then?**

Listen for the `peer-video-state-change` event on the client. Its payload contains `action` and `userId`. The Zoom plugin for Claude handles both actions in its Video SDK for Web rendering guide:

```javascript
client.on('peer-video-state-change', async (payload) => {
  const { action, userId } = payload;

  if (action === 'Start') {
    const element = await stream.attachVideo(userId, VideoQuality.Video_360P);
    const container = document.getElementById(`video-${userId}`);
    if (container) {
      container.appendChild(element);
    }
  } else if (action === 'Stop') {
    await stream.detachVideo(userId);
    const container = document.getElementById(`video-${userId}`);
    if (container) {
      container.innerHTML = '';
    }
  }
});
```

On `'Start'`, you attach the remote user's video and append the element to that user's container. On `'Stop'`, you call `detachVideo()` for that user and empty the container.